`agents-md-optimizer` is the one skill included in MSApps Agents MD Optimizer, a plugin in the Claude marketplace. As the listing describes it, the skill audits bloated agent-instruction files and rewrites them lean. The files it covers are CLAUDE.md, AGENTS.md, and their local and user-level variants. It can also author a new file from scratch, following the 200-line "recipe book" principle.